**How does Claude know when to use my skill?**

Mainly through the `description` field in the YAML frontmatter, the metadata block at the top of SKILL.md. The skill-creator skill in Anthropic's financial-services repository calls `description` the primary triggering mechanism for a skill, because it helps Claude understand when to use it. For that reason, skill-creator says the description should contain two things: what the skill does, and the specific triggers or contexts for when to use it. A skill's name and description are the metadata that is always in context, while the rest of SKILL.md loads when the skill triggers.